**Should I keep returning errors for zoom requests?**

*My executor for Claude's computer use toolset has no zoom, so I answer those calls with an error. Is that the intended pattern? I'd also like to cache the tool definition.*

Withhold the action instead. `zoom` is enabled by default on `computer_toolset_20260801`, and an environment that can't produce zoom images should switch it off through `configs`, the per-member settings. The caching request fits on the same entry:

```json
{
  "type": "computer_toolset_20260801",
  "configs": { "zoom": { "enabled": false } },
  "cache_control": { "type": "ephemeral" }
}
```

The `cache_control` line sets a prompt caching breakpoint at the toolset definition. Keep a small fallback in your executor: if a call to a withheld member does arrive, answer that block with a `tool_result` that has `is_error: true`.